Authenticating the SDK and entering an external meeting are separate needs for a Linux bot that transcribes Zoom calls, and each has its own token. Joining external meetings calls for an OBF token. SDK authentication calls for a JWT token, produced from the app's client ID and client secret. Step 1 of "Transcription Bot (Linux)", a guide in the partner-built Zoom plugin for Claude, is titled "Generate JWT & OBF Tokens" and covers both.